**Manual mode on a terminal resume in Claude Code**

Manual is a Claude Code permission mode with a two-part rule on terminal resume (`claude --continue`, `claude --resume <session-id>`, or `claude --resume <name>` matching one session, without `-p`). A session that ended in Manual stays in Manual when a new session would start in auto mode from the built-in default. When a `defaultMode` value from a settings file takes effect, Claude Code starts the resumed session in that configured mode instead of Manual.